A volunteer maintainer of an open-source mapping library has a wish list: label incoming issues, keep the documentation current when the API changes, and tidy the repository on a timetable. He wonders whether recipes already exist for any of these. The solutions guide for Claude Code Action, Anthropic's Claude Code action for GitHub pull requests (PRs) and issues, lists all three. The guide is `docs/solutions.md` in anthropics/claude-code-action, and it covers eight scenarios:

1. Automatic PR code review
2. Reviewing only specific file paths
3. Reviewing PRs from external contributors
4. A custom PR review checklist
5. Scheduled repository maintenance
6. Issue auto-triage and labeling
7. Documentation sync on API changes
8. Security-focused PR reviews

His three wishes match issue auto-triage and labeling, documentation sync on API changes, and scheduled repository maintenance. The other five scenarios concern pull request review.